An application that already compacts its Claude API conversation in a loop needs just two edits to preserve its latest turns verbatim: narrow the messages that go into the summarizing request, and append the retained turns behind the compaction block (the returned summary) when swapping the history. Its `stop_reason` test can stay, the rules for continuing from a summary still apply, and later requests need no rework. A loop edited this way performs keep-tail compaction, a beta pattern on Claude Platform.